When a call to the legacy Usage and Cost API for Claude Console organizations fails to authenticate, check how far the key reaches. A credential limited to one workspace will not work, and workspace keys fall in that group. An organization-scoped personal or service account key is valid, acting with whatever permissions its user or service account holds. The two other valid choices are an access token scoped `org:admin` and a Console Admin API key.